Shopping by Supraise, the Claude plugin for shopping across major US retailers, can be used for searching without an account. A Supraise account is needed for four other things: carts, checkouts, orders and gift plans. A user with no account can ask Claude for products and see the results, but cannot build a cart.